**Is the advisor in Claude Code worth building my workflow around?**

*A colleague mentioned an "advisor" that gives Claude a second opinion. What is it, and should I start depending on it?*

In Claude Code, the advisor is a second model, typically a stronger one, that Claude consults at key moments in a task. One such moment is just before Claude commits to an approach, when escalating a hard decision to another model matters most.

Be careful about depending on it, though. The advisor is deprecated, and it turns off starting in January 2027. Any habit, script, or team process that assumes Claude Code can consult the advisor has a limited life, so plan for it to be gone from that point on.